**Isn't a tool result part of the session?**

*I've always treated anything in a tool result as session content. So if my custom tool returns a link, web fetch sees it as a URL that appeared in the session, correct? This is Claude Managed Agents with async tools.*

Not dependably. Web fetch is supported in Claude Managed Agents (beta) sessions with async tools, but a URL that arrives in a custom tool's result might not count as a URL that appeared in the session. "Might not" means you can't build a flow on the result alone.

If fetching that link is required, confirm that it's a URL you expect, then send it in a `user.message` instead of depending on the tool's output.